Text that spans a line break won't be found by a default content search in Claude Code, because a pattern is normally confined to one line. Claude lifts that limit by passing `multiline: true`. To shrink the set of files searched, it can restrict by language, giving `py` or `rust` as the `type`, or by file name, giving something like `**/*.tsx` as the `glob`. All three options are parameters of the Grep tool.